**When a long prompt leaves Claude unsure what goes with what**

A prompt packed with content can sometimes leave Claude uncertain about how its parts are grouped and what role each part plays. This is a particular concern when a developer fills a template with a large volume of data, since the inserted text sits right beside everything else. A simple remedy adds structure and clarity: surround each piece of content with an opening and a closing marker in angle brackets, for example `<sales_records>` and `</sales_records>`. These markers are XML tags.